**What's in the Default cloud environment in Claude Code? Full internet? Anything preconfigured?**

Not full internet, and nothing preconfigured. **Default**, the environment that Claude Code onboarding sets up for cloud sessions, carries no configuration of its own.

Its network access level is **Limited**. Sessions can reach package registries and other domains on the allowlist, so a domain outside that default allowlist calls for a configured environment.

Default also defines no environment variables and no setup script, which is the script an environment can run before Claude starts working. A session in Default therefore begins with only the pre-installed tools. If your project relies on other domains, variables, or dependencies that must be installed up front, configure an environment that provides them.